**Q: Will my Python app pick the same Claude credentials as the `ant` CLI on the same machine? We have both federation variables and a logged-in profile.**

That depends on the SDK version. Current Anthropic SDKs follow the same first-match order as the Anthropic CLI (`ant`), minus `ant`'s platform steps (Google Cloud, AWS, Microsoft Foundry, Amazon Bedrock). Workload Identity Federation variables therefore come before the active profile, the stored login on disk. Older releases reverse that pair: Python before 2.0, TypeScript before 1.0 and PHP before 1.0 try the active profile before federation, and those TypeScript versions try a `default` profile first too. On a Python SDK older than 2.0, your app could use the profile while `ant` uses federation.